A user should be able to watch database queries and document reviews as they happen, which is why Claude is told to report its status at all times while researching with the clinical-trial-protocol skill. A status line might read:

```
🔍 Searching Product Classification Database...
```

Thoroughness is the companion instruction, on the stated grounds that "protocol quality depends on good research". Both appear in the notes for Claude in the skill's research step, which Anthropic distributes with its healthcare plugin.